The `files()` accessor on a Claude Java SDK client exposes the Claude Files API, which stores uploaded files so that messages can refer to them by ID. Its methods are `.upload(...)`, `.list()`, `.delete(String fileId)`, `.download(String fileId)` and `.retrieveMetadata(String fileId)`. The Files API is out of beta, and these calls go out with no beta header when the project uses SDK 2.56.0 or later.

```java
import com.anthropic.models.files.FileMetadata;
import com.anthropic.models.files.FileUploadParams;
import java.nio.file.Paths;

FileMetadata meta = client.files().upload(
    FileUploadParams.builder()
        .file(Paths.get("/path/to/doc.pdf"))
        .build());

client.files().list();
client.files().retrieveMetadata(meta.id());
```